The decision guide in the Zoom plugin's Meeting SDK (Windows) skill helps developers choose among three ways to build a custom Zoom meeting UI. The plugin sits under `partner-built/zoom-plugin` in Anthropic's knowledge-work-plugins repository on GitHub. The three options are SDK-Rendered, in which the SDK draws video into the developer's window through `ICustomizedVideoContainer`; Self-Rendered, in which the app receives raw frames through `IZoomSDKRenderer` and draws them itself; and Hybrid, which runs both together in one application. For each option the guide lists the situations that call for it.